A technical writer's agent has finished its commands, and the sandbox has since shut down. He wants to read what the agent said and then ask it one more thing in the same conversation.

In the NVIDIA OpenShell sandbox quickstart for Claude Managed Agents (anthropics/claude-quickstarts), both jobs go through session events in the `ant` CLI, with `$session` holding the `sesn_...` ID. This lists the text of the agent's messages:

```sh
ant beta:sessions:events list \
  --session-id "$session" \
  --type agent.message \
  --transform 'content.#.text' \
  --format yaml
```

A follow-up is a `user.message` event, with his text in place of the `...`:

```sh
ant beta:sessions:events send \
  --session-id "$session" \
  --event '{type: user.message, content: [{type: text, text: "..."}]}'
```

He does not need to restart anything by hand. Sending the message restarts the stopped sandbox, and the `start.sh` terminal prints `(restarting)`. The list command then shows the new reply.